**`scan_did_not_finish` vs. `scan_unavailable`: same handling?**

*Both show up as the `reason` on `errored` plugin content scans in the Claude Plugins API, and they sound interchangeable. Can I route them to one code path?*

Keep them separate. `scan_did_not_finish` means the scan did not finish, or its result is no longer available, and the response is to get a new scan. `scan_unavailable` means the scan could not run, or its result is unavailable at the moment. For that value, check the unavailable result before you do anything else, beginning by reading the version again after a few minutes. When scan results are unavailable, every scanned version in the response reads `scan_unavailable`, even one whose scan is `completed`.